# Worked example: reading the end of an auto mode run

A developer uses the Claude Agent SDK for TypeScript 0.3.321 in `auto` permission mode. Three subagents finish, and their reports queue up for the main session. The host logs this:

| Order | Message | Detail |
|---|---|---|
| 1 | result for report A | empty `result`, `num_turns: 0` |
| 2 | result for report B | empty `result`, `num_turns: 0` |
| 3 | result for report C | the last report, not emptied |
| 4 | system message | `session_writes_lost` |

**Rows 1 to 3.** The two empty results are expected. Version 0.3.321 changed queued subagent reports in auto mode so that they share one model call. Every report still has its own message and its own result, but all except the last end in an empty `result` with `num_turns: 0`. A host that treats empty text as a failure would raise two false alarms here.

**Row 4.** This message, added in 0.3.317, follows the last result. It means that a full disk or disk quota stopped the CLI from saving the session transcript or `~/.claude.json`. Its presence also shows that the CLI exits 0, because 0.3.319 restricted it to that case. A run ending on an error result would have produced just the stderr line.

**Sign-in expiry.** A result may include `credential_expires_at`, which version 0.3.318 added. It states when the stored claude.ai sign-in in use ends. The field is optional, so the developer's code handles its absence.

**Cache accounting.** `ModelUsage` holds token counts. Version 0.3.311 split `cacheCreationInputTokens` by cache lifetime into `cacheCreationEphemeral5mInputTokens` and `cacheCreationEphemeral1hInputTokens`, and the developer records both.